The usual "Delete" steps for chats on Anthropic's consumer products, such as Claude Free and Claude Pro, cover conversations on claude.ai and in the mobile apps. One product handles data removal through a different process of its own, distinct from conversation deletion. That product is Claude Duet, and its data is deleted by its own method.